**Worked example: a plugin developer's afternoon with Claude Code 2.1.325**

A developer is building a Claude Code plugin whose folder contains a `.claude/skills` directory. She starts Claude Code one level above the plugin and loads it with `--plugin-dir`. The skills in that nested directory are missing. In 2.1.325 this is expected, because such folders no longer load from a session started above them. She restarts Claude Code in the plugin folder.

Next she sets up `/loop` to run a skill that declares `allowed-tools`. Claude Code asks before running it, as it now does for `/loop` and scheduled tasks whenever a skill declares `allowed-tools` or hooks. To let it run unattended, she adds an entry to `permissions.allow` in this form, with her skill's name in place of `name`:

```
Skill(name)
```

Later a subagent, a helper agent working on part of the job, writes a long answer and is cut off at the output token limit. Earlier versions returned only the end of such an answer. Version 2.1.325 asks the subagent for the whole answer again, more briefly.

Meanwhile a background task on an MCP (Model Context Protocol) server puts a question to her. She is busy and presses Esc. Nothing goes to the server, because Esc on such a question now means "answer later", and the question stays in `/tasks`. Claude has been told that the task is waiting for her answer, so it can point her to `/tasks`.